Someone who wants to revise an existing presentation in chat, for example by rewriting or redesigning slides, inserting new ones, or changing the deck's structure, can do so with a Claude marketplace connector that also adds images from three places: stock photos, web search and the user's Team Assets. These edits apply both to decks the connector created and to decks the user had before. The connector is Beautiful.ai MCP.